Nothing retries a policy refusal by default on the Claude API. A developer who sends a plain request to Claude Fable 5.2 and expects another model to step in after a decline will find that the request just ended. Getting a rescue requires opting in to refusal fallbacks, a beta feature enabled by adding the server-side `fallbacks` parameter. That route is closed for Batches API requests, which reject it. Amazon Bedrock, Vertex AI and Microsoft Foundry lack it, and Claude Platform on AWS is not listed as offering it, so clients there use `BetaRefusalFallbackMiddleware`, which runs on the client side.